An engineer on a recruiting platform is asked to connect the company's AWS account to its Anthropic organization by the end of the day, so that approved programs can apply to Claude use there. He inherited the account and doesn't know what arrangements it already carries.

Linking a cloud account on Claude Platform calls for a data retention check first. The organization should contact its Anthropic account team before linking if any of these is true:

* The account already has zero data retention (ZDR).
* The account already has a data retention exemption.
* The organization offers ZDR to its end customers.

The linking setup starts with a step to check for reasons to wait. The engineer should find out whether any condition holds, and talk to the account team before proceeding if one does.